**Troubleshooting entry: "I set `stream=True`, but where is the finished message?" (Anthropic Python SDK)**

**Symptom.** A developer streams a response from Claude with this code, sees a series of event types printed, and has no complete message at the end:

```python
from anthropic import Anthropic

client = Anthropic()

stream = client.messages.create(
    max_tokens=1024,
    messages=[{"role": "user", "content": "Hello, Claude"}],
    model="claude-opus-5-6",
    stream=True,
)
for event in stream:
    print(event.type)
```

**Cause.** Nothing is broken. The SDK streams with Server-Sent Events (SSE), and `client.messages.create(..., stream=True)` hands back only an iterable of those events. It does not assemble a final message object, which is why it uses less memory. Moving to `AsyncAnthropic` changes nothing here: the interface is the same, with `await` on the call and `async for event in stream` for the loop.

**Fix.** Use the streaming helper, `client.messages.stream(...)`. It is a context manager that adds accumulation and SDK-specific events, and it exposes both the accumulated text and the final message.

```python
import asyncio
from anthropic import AsyncAnthropic

client = AsyncAnthropic()


async def main() -> None:
    async with client.messages.stream(
        max_tokens=1024,
        messages=[{"role": "user", "content": "Hello, Claude"}],
        model="claude-opus-5-6",
    ) as stream:
        async for text in stream.text_stream:
            print(text, end="", flush=True)
        print()

        message = await stream.get_final_message()
        print(message.to_json())


asyncio.run(main())
```

`stream.text_stream` yields the text, `get_final_message()` returns the whole message, and `to_json()` gives a printable form of it.

**When to leave the original code alone.** If the events are all that the program consumes, `stream=True` is the lower-memory choice.